A developer building an internal dashboard has started writing two data classes, one for setups hosted by Anthropic and another for those her company hosts, assuming the API replies differ in shape.

One class is enough. The beta Claude API call `POST /v1/environments` returns a `BetaEnvironment` object, a unified resource for cloud and self-hosted environments alike. Its `type` is always `"environment"`, and its `id` has the form `env_...`. It also carries `name`, `description`, `metadata` and `config`, plus a `scope` that is optional. The `description` is null when none was set, so her class should allow for that. An excerpt of a response:

```json
{
  "id": "env_011CZkZ9X2dpNyB7HsEFoRfW",
  "type": "environment",
  "name": "python-data-analysis",
  "metadata": {},
  "scope": "organization"
}
```

To tell the two kinds apart, she reads `config.type`, which is `"cloud"` or `"self_hosted"`.